# Four questions about a designed binder, compared

Sections 2 through 5 of the binder-gauntlet dossier template, part of Anthropic's life-sciences repository, each examine a de novo miniprotein binder from a different angle.

| Section | Question | Reported evidence |
|---|---|---|
| 2 Function | Is it predicted to block? | Superposition against the natural partner or known ligand complex: clash volume or clashing-atom count, footprint overlap fraction, "predicted blocker yes/no" |
| 3 Specificity and species cross-reactivity | What else might it bind? | For each design and each panel protein, the confidence and whether a pose forms at all |
| 4 Robustness | Does the prediction hold up? | Contact-persistence fraction and pose RMSD spread across seeds/models, self-association co-fold result, monomer refold pLDDT/RMSD |
| 5 Native context | How does it fit the full target? | Glycosylation sequons or annotated sites, disulfides and natural variants within or adjacent to each footprint; approach direction relative to the membrane or neighbouring domains |

The specificity panel holds two kinds of rows that are read differently. Paralogs (related proteins within a species) and other off-targets should score low. Orthologs (the counterpart protein in another species) are reported as predicted cross-reactivity, which the use case may or may not want. The dossier must state that co-folding confidence, the confidence of a structure predicted for two proteins together, separates on-target from off-target only roughly.

Two of the four add work for lead designs. Robustness asks for proposed binding-dead mutants, meaning variants intended to lose binding, along with their re-predicted scores. Native context asks for the result of re-predicting leads against the full extracellular region or full domain architecture.